The maintainer of a community MCP (Model Context Protocol) client library has to let applications hand over one more value after a login redirect. She fears that adding a required argument would break every project calling her callback function.

SEP-2468, a Final MCP proposal created 2026-03-25, addresses this. It recommends `iss`, a parameter identifying the authorization server that issued a response, and requires clients to validate it. For SDKs, it expects authorization callback signatures to be widened additively, for example through an optional `iss` argument, so existing call sites keep compiling.

Compiling is not the same as working, though. If a server advertises `authorization_response_iss_parameter_supported: true` and an application still omits `iss`, its flows will be rejected until it reads `iss` from the redirect URI along with `code`. Her users need that warning. Later protocol changes appear in the current MCP specification, which takes precedence over the SEP.